The cash-flow-snapshot skill in Anthropic's small-business plugin keeps four core rules when ledgers, Shopify and Ramp are added as inputs. Confidence bands still come from each customer's historical payment variance. Risk flags still name the specific customer, amount and days overdue. The CSV path remains fully supported and produces the same forecast. Finally, no number is ever invented, and any system that returned nothing is reported by name as unavailable.